**Q: What changed when Runway made Claude Sonnet 5.5 the default in its agent?**

Usage rose and costs fell. In the four weeks after Claude Sonnet 5.5 became the default reasoning layer of Runway Agent, meaning the model that reads the brief, plans the piece and makes decisions along the way, weekly Agent tasks rose about 23%. That increase came from the same cohort of users, so it did not depend on new people arriving. Anthropic's Runway case study explains the rise by saying users were handing the agent more work because they were satisfied with its output. The agent also became cheaper to run. The 23% figure covers that four-week window.